**How settled are the findings from Anthropic's May 2026 Claude Cowork study? Will there be updates?**

Anthropic called the study "just a single snapshot," noting that Claude Cowork was still new and that its uses were evolving quickly. The stated goals were to give a reference point to people figuring out how to integrate AI products into their daily work, and to show where use was most concentrated. As for updates, Anthropic said it planned to continue publishing data as usage grows and shifts, and to report on what changes over time. The percentages reflect sessions sampled from May 11 to 31, 2026.